**How do I prepare refused `content` for a Claude fallback credit retry?**

*I want the fallback model to finish the refused answer. Do I need to cut the refusal message out of `content` first?*

There's none to cut. In the Claude API's fallback credit beta, when the refusal's token can continue the response, `content` has only the model's output. The explanation sits in `stop_details.explanation`.

Three edits are needed before you send `content` back, in this order:

1. Remove every client `tool_use` block that lacks a `tool_result`.
2. Remove a `fallback` block left by an earlier server-side fallback. You may keep it in place if you send a `server-side-fallback` beta, which that block needs.
3. If the final block is now `text`, strip its trailing whitespace.